**Being notified of events and state changes on Zoom RTMS signaling**

To subscribe to events, a Zoom RTMS client sends `msg_type` 5 over the signaling WebSocket, which is the control-plane connection. Notifications from the server arrive as `msg_type` 6, while a change in stream state comes as 8 and a change in session state as 9. The partner-built Zoom plugin in anthropics/knowledge-work-plugins names these, in its manual WebSocket example, `EVENT_SUBSCRIPTION` (5), `EVENT_UPDATE` (6), `STREAM_STATE_UPDATE` (8) and `SESSION_STATE_UPDATE` (9). Only the subscription is sent by the client. In the example's signaling handler, an event notification is passed to its own function:

```javascript
case 6:  // EVENT_UPDATE
  handleEventUpdate(msg, streamId);
  break;
```